**A set of related agreements that is too large for one request**

Suppose a legal team needs one summary of several related agreements, and together they exceed Claude's context window. The workaround is to stop treating the text as a single input. Each small piece is processed on its own, producing a partial summary, and those partial results are merged into one summary of the whole. A single lengthy document that overflows the window gets the same treatment. The name of this chunking technique is meta-summarization.